**How does the security-guidance plugin know when to run? I'm debugging alongside my own automation and want the exact trigger points.**

It's built entirely on hooks, Claude Code's mechanism for running your own code at specific points in Claude's loop. The plugin registers five:

| Hook event | Job |
| :- | :- |
| `SessionStart` | Bootstraps the plugin's Python environment |
| `UserPromptSubmit` | Captures the working-tree baseline for the end-of-turn diff |
| `PostToolUse` on `Edit`, `Write`, `NotebookEdit` | Runs the per-edit pattern match |
| `Stop` | Runs the end-of-turn diff review in the background |
| `PostToolUse` on `Bash`, filtered to `git commit` and `git push` | Runs the commit and push review in the background |

Commits from your own shell, including the `!` shell escape, aren't reviewed, because that layer fires only on Claude's Bash tool.